**Claude said "I lost my connection" in the middle of a task in Slack. Is my own internet the problem?**

That message is about Claude's machine. Claude Tag, the Claude you mention as `@Claude` in Slack, runs each thread's session on a sandbox machine. When that machine stops partway through a turn, Claude posts a disconnect message in the thread. It begins either "I got disconnected partway through and may not have finished" or "I lost my connection".

Treat the step Claude was on as possibly unfinished. The rest of the message tells you what comes next: it either says Claude is recovering on its own and how long to wait before mentioning it, or it asks you to mention Claude so it can start again.